Anthropic's small-business plugin includes `tax-prep`, a skill that can build a year-end 1099-NEC list from payee-level payment detail. The skill forbids Claude from merging payees automatically. When two payee names look alike, Claude flags them and a person decides whether they are the same. The illustration given in the skill is the pair "John Smith" and "John A. Smith", one name with a middle initial and one without.